The `environments->create` method, found under `$client->beta` in the Anthropic PHP SDK, takes a `name` and a `config` array and returns a new Claude Managed Agents environment. Here the config selects a cloud environment with limited networking and sets both `allow_package_managers` and `allow_mcp_servers` to true. The `id` property of the returned object begins with `env_`.

```php
$environment = $client->beta->environments->create(
    name: 'my-dev-env',
    config: ['type' => 'cloud', 'networking' => ['type' => 'limited', 'allow_package_managers' => true, 'allow_mcp_servers' => true]],
);
echo "Environment ID: {$environment->id}\n"; // env_...
```